Proof that an agent's JWT really came from the customer's issuer rests on the issuer's key. Your authorization server selects that key by `kid`, requires the algorithm in the JWT's `alg` to be the same as the key's own (at present `ES256`), and validates the signature. HMAC algorithms and `none` are never acceptable. This is the signature check for workload authorization grants in Claude Managed Agents, a beta offered by request.